A recipe-collection app has Claude gather cooking pages and download attached files. The developer is careful with page text but assumes that tab titles and download paths are harmless bookkeeping, since his own code reports them.

Those values still originate with the page. In Claude's browser use tool (`browser_toolset_20260801` on the Claude API), the application reports tab and download details to Claude in a `browser_state` content block inside a tool result. Everything a page supplies counts as untrusted input, and that includes what travels in this block:

- tab titles and tab URLs,
- each download's `url`, `path`, and `error`.

The reason is that any page on the open web can contain text written to manipulate Claude. The developer should apply the same distrust to a tab's title or a download's error string as to the body of the recipe page.